# Design note: a "written by" badge for streamed answers

**Goal.** A chat interface built with the Python SDK for the Claude API shows a small badge naming the model behind each answer. Requests go to `claude-opus-5-6` with server-side fallback turned on. That feature retries a refused request on a different model within the same API call. It is in beta, behind the header `server-side-fallback-2026-07-01`, on the Claude API and on Claude Models on Google Cloud (Anthropic managed).

**Constraint.** The badge cannot be a fixed value copied from the request. During streaming, a second model may step in after part of the answer is already visible, so anything that labels or logs authorship has to follow the handover.

**Decision 1: seed the badge from the stream.** The `message_start` event carries a model name, and it is not always the requested one. If the refusal came before any output, or if sticky routing applies, the fallback model appears there from the start.

**Decision 2: overwrite the badge at every `fallback` block.** A handover arrives as a `content_block_start` event whose block type is `fallback`, and `to.model` holds the new author.

```python
model = None
for event in stream:
    match event.type:
        case "message_start":
            model = event.message.model
        case "content_block_start":
            block = event.content_block
            if block.type == "fallback":
                model = block.to.model
```

**Decision 3: leave the message body alone at a handover.** The fallback model picks up from the words that have already streamed. The interface changes the badge and keeps appending; it clears nothing.

**Exception.** When the stream ends with the stop reason `refusal`, no model answered. The interface drops the text, which leaves the badge with nothing to label.